**Is there a term for a rough, overall sense of how quick a Claude model is?**

*I'm new to this and don't need a token-level breakdown yet.*

Baseline latency is the term you're after. It's the time a Claude model takes to process the prompt and generate the response, measured without considering input and output tokens per second. What you get from it is a general idea of the model's speed.

Keep it separate from time to first token (TTFT), another measurement you'll come across. TTFT runs from the moment the prompt is sent until the first token of the response is generated, and it's particularly relevant when you stream responses to users.